**What organizations handed to Claude Cowork**

When Anthropic wrote about enterprise use of Claude Cowork on April 9, 2026, it compared the product's early adoption with that of Claude Code. Developers using Claude Code had shifted from giving Claude questions to giving it whole tasks. Anthropic said it saw this pattern repeating across the entire organization with Claude Cowork, and reported that teams outside engineering accounted for the vast majority of usage.

Anthropic also qualified the claim. Functions like operations, marketing, finance and legal were not handing over their core work. What they gave Claude Cowork was the work that surrounds their most critical tasks, with project updates, collaboration decks and research sprints as examples.

Three customers appeared in the same post. Jamf took a performance review with seven facets and turned it into a guided self-evaluation lasting 45 minutes. It went on to build similar workflows for vendor reviews and for incident response. Airtree, a venture firm, built a workflow for board prep that pulls from a portfolio company's Drive, Slack updates and competitor news, and cross-references the material against the previous prep. Zapier set out to surface engineering bottlenecks and connected Claude Cowork to its org database, Slack and Jira. It got back a dashboard, team-by-team analyses and a prioritized roadmap, which Product and Design Ops then copied for themselves.